**Q: I'm a PM and new to legal review. When Claude's product-legal plugin looks at "contractual commitments," what is it actually reading, and does it apply to an internal tool?**

Contractual commitments is the first category of the Eight-Category Launch Review Framework in Anthropic's Product Counsel plugin (`product-legal`). Its key question is "Does this conflict with any customer-facing promise?" To answer it, the review checks the Terms of Service, SLA (service level agreement) commitments, marketing materials, published documentation and customer contracts, paying particular attention to enterprise MSAs (master services agreements) with custom terms.

An internal tool would not trigger it. The category is auto-skipped when nothing customer-facing changes, and the framework's examples are an internal tool, infrastructure work, or a change invisible to users.